The opening lines of Anthropic's example ticket routing prompt assign Claude its role: "You will be acting as a customer support ticket classification system." After the ticket text, a second instruction sets out how to read it:

```text
Please carefully analyze the above request to determine the customer's core intent and needs. Consider what the customer is asking for or has concerns about.
```

Together these give Claude a clearly defined job, which is to analyze the request and output an intent label with a one-sentence summary.